On Monday morning the office proxy at a game studio was down for a few minutes. A gameplay programmer opened a local session in the Code tab of Claude Desktop on 3P during that window. Later, the help desk noticed that his session was reaching the model with no proxy, even though the app window was proxied.

The studio's PAC (proxy auto-configuration) script listed a proxy for the inference endpoint and also allowed `DIRECT`. In Claude Desktop on 3P, that combination lets the agent, the Claude Code engine behind each session, connect directly if the proxy accepts no connection when a local Code session starts. In `main.log`, a line containing `handing out no proxy` shows that a local Code session was given no proxy.

To change this outcome, the help desk adjusts the PAC rule for the inference host or pins a proxy with `egressProxyUrl`.